# Deciding whether to automate a Claude Tag Bundle's plugin list

Automating a Claude Tag Bundle's plugins suits teams that keep a version-controlled plugin list or hand plugins out from a pipeline. A Bundle gives Claude tools in the Slack channels and workspaces that it is attached to, and its plugins add skills, hooks and MCP servers to Claude's sessions. Work through these four checks before building on the Claude Tag API.

**1. Is the organization on Claude Enterprise?** The Claude Tag API is a beta (header `experimental-claude-tag-2026-10-21`), and no other kind of organization can use it.

**2. Is the organization allowed to add plugins at all?** Some are not. They are called organizations with restricted changes, and the group includes organizations that store data outside the US. If yours is one, a pipeline that adds plugins through the API is the wrong plan. Be cautious with removals too, because such an organization might be unable to add back any plugin that it takes out.

**3. Do the plugins qualify?** The Claude Tag Bundle rules and limits lay out which plugins can be added, how entries in the list must behave, and which limits apply. The API refuses a plugin that doesn't meet the conditions for adding. Even in an unrestricted organization, it can't restore some removed plugins, such as one limited to a group of members.

**4. Which scopes does each job need?** An Enterprise Admin API key reads a Bundle's plugins with `read:claude_tag`, looks up the organization's plugin IDs with `read:plugins`, and changes the list with `write:claude_tag`. Withholding the two read scopes does not block an addition, because `write:claude_tag` is enough without them. A job that only reports on plugin lists needs no write scope, and keys that do have it should go to few holders.